An irrigation-scheduling company wants its agent's field notes refreshed every ten seconds, with removals recorded rather than carried out. Its regional teams use three different languages and need matching settings.

For Claude Managed Agents (beta) self-hosted sandboxes, both choices are options on `EnvironmentWorker`, the SDK class that runs tools and syncs memory stores (the persistent files attached to a session).

Python, in seconds:

```python
EnvironmentWorker(
    client,
    environment_id=environment_id,
    environment_key=environment_key,
    workdir="/workspace",
    memory_sync_interval=10,
    memory_sync_deletions="log_only",
)
```

TypeScript, in milliseconds:

```typescript
new EnvironmentWorker({
  client,
  environmentId,
  environmentKey,
  workdir: "/workspace",
  memorySyncIntervalMs: 10_000,
  memorySyncDeletions: "log_only",
});
```

Go, as a duration:

```go
environments.EnvironmentWorkerOptions{
	Workdir:             "/workspace",
	MemorySyncInterval:  10 * time.Second,
	MemorySyncDeletions: environments.MemorySyncDeletionsLogOnly,
}
```

Ten seconds is quicker than the 15-second default and above the 5-second minimum, at the price of more memory-store requests. Log-only mode logs each would-be delete and leaves the file in the store.